mgdb, the metagenomic database plugin for Claude, refuses sign-ins from several kinds of accounts. It doesn't accept Claude Console accounts, K-12 schools or Claude for Teachers accounts. It also turns away organizations that have the HIPAA-ready configuration, zero data retention, customer-managed encryption keys, Access Transparency, IP allowlisting or other special data-handling terms. Admins of these organizations shouldn't add mgdb.